**Q: An unfamiliar hostname showed up in the egress log for our self-hosted Claude Managed Agents server. It's not the model provider, the database, MCP, OAuth, or Git. Should I worry?**

Check the conditional destinations first. Depending on your configuration, the server may also contact:

- services that issue its credential for model calls, if it gets that credential from a service
- a cloud provider's model-listing service, if your provider lists models separately
- an OpenTelemetry collector
- identity providers listed for single sign-on
- a secret manager or key management service, plus the services that issue the credential for it
- any other service that you configured it to call

Write down the hosts that your deployment uses for every destination. Any host in the egress proxy or firewall log that's missing from your list is unexpected traffic.